The container for Samira's Claude Code sign-in service won't stay up on Cloud Run. She is an IT generalist at a furniture retailer, and the logs show the process exiting during startup after timing out on its database connection.

When Claude apps gateway exits at boot with a Postgres connection-timeout error on Cloud Run, either the service isn't attached to the VPC, or the Cloud SQL instance has no private IP on that VPC. Samira checks both sides.

For the service, she deploys with `--network` and `--subnet` to get Direct VPC egress, which lets it reach the Cloud SQL private IP directly. The example deploy command uses these flags:

```bash
--network="$VPC" --subnet=cc-gateway-subnet --vpc-egress=private-ranges-only
```

For the database, the Cloud SQL instance should be created with `--no-assign-ip` and with `--network` pointing at the same VPC. Samira had left out the service's network flags, so she adds them and redeploys.